**Newbie question: are the screenshots I send back to Claude during computer use free, since my own machine takes them?**

They aren't free. Your machine captures them, but once a screenshot or zoom image goes back to Claude in a tool result, it is billed as image input. The tool execution results you return to Claude consume tokens as well.

So a session's token use includes the definition overhead of the computer use tool, the images, and the results. One more item appears if the workflow also uses the bash or text editor tool: each has token costs of its own, separate from computer use. The response `usage` field reports the exact count for any given request.